A freelance developer keeps several clients' projects in neighboring folders. He was used to Claude Code checking with him once before it first looked at a file outside the project he had open, and he treated that question as his reminder. After an update, the question never came.

The question belonged to auto mode, the Claude Code mode that relies on a safety check. Claude Code 2.1.339 (December 7, 2026) removed auto mode's one-time question before its first read outside the working directories, so he should no longer count on it.

To keep Claude out of the other folders, he can use this setting, which still blocks reads outside the working directories:

```
permissions.blockReadsOutsideWorkingDirectories
```

The setting blocks such reads; the release took away only the one-time question.